The self-sufficiency assessment at Mid-Ohio Food Collective is a picture of a household's housing, income and health needs beyond the food visit. The Ohio food bank's team built it in a matter of weeks. Case managers record it in the same system that holds referrals from FreshTrak Health, the platform through which partner health systems refer patients to the Food Collective. According to Anthropic's case study, health plan partners can now see whether a referral became a visit and whether a visit became a healthier patient.